The Code Execution Result in the final response of the Claude Cookbook's Programmatic Tool Calling (PTC) expense example (November 24, 2025, `claude-sonnet-4-6`) was a compact report. PTC is the Claude API approach where Claude's code calls tools in the code execution environment. The stdout contained no raw expense line items. Each over-budget employee got a name and ID, a budget limit, travel spending and the excess, as in this entry:

```
Alice Chen (ENG001)
  Budget Limit: $5,000.00 (Standard)
  Travel Spending: $9,177.88
  Exceeded By: $4,177.88
```

Claude's closing text summary repeated the same figures.